**Naming chromatography results in ASM**

When HPLC output is converted to the Allotrope Simple Model (ASM), most field names carry over closely. Peak Area and Peak Height become `peak_area` and `peak_height`, Retention Time becomes `retention_time`, Injection Volume becomes `injection_volume`, and Flow Rate becomes `flow_rate`. Two names change more: Column Temp maps to `column_oven_temperature` and Sample ID to `sample_identifier`. The list comes from the field classification guide of the Bio-Research plugin's instrument-data-to-allotrope skill, which derives it from Benchling's allotropy library and treats each instrument's parser code there as authoritative.